**After I've pulled Lusha contacts into a Claude conversation, can I push them to Salesforce, or are they stuck in the chat?**

They aren't stuck. The Lusha plugin in the Claude marketplace includes a component named `save-or-export`, which takes Lusha contacts or companies from the conversation and sends them to one of two kinds of destination. It can save them to a Lusha Workspace table, or it can export them to your CRM (customer relationship management system). Salesforce is one of the CRMs that Lusha's listing names, HubSpot is another, and the listing adds that other supported CRMs work as export targets too.